A ballet company's part-time developer keeps a snippets file for maintaining Claude's access to the rehearsal schedule. It has two empty slots, labeled "ID of our signing cert for first upload" and "ID of our signing cert for later lookups."

One snippet fills both. For a Claude Enterprise MCP tunnel with your own certificates, this OpenSSL 3 command prints the SHA-256 fingerprint of the certificate authority (CA) certificate. Run it in the directory that holds `ca.crt`:

```bash
openssl x509 -in ca.crt -noout -fingerprint -sha256 | cut -d= -f2 | tr -d : | tr A-F a-f
```

The pipeline strips the label and colons and lowercases the hex letters. When adding a CA, compare the output with the full fingerprint that the Owner copies from the new row. When confirming that a CA is active, have an Owner find the value under **Certificates** on the tunnel's page.